Richpanel, a helpdesk in which AI agents resolve customer conversations, reported its usage volume for a 90-day period on its Claude marketplace listing. In the 90 days through October 5, 2026, the company said, it processed more than 700 billion tokens, with 735 billion given as the specific figure. Those tokens were spread across 12.6 million AI conversations.